# Value shapes in `claude_user_settings_updated` activities (Compliance API)

The Claude Compliance API endpoint `GET /v1/compliance/activities` reports changes to a user's personal settings as activities of type `claude_user_settings_updated`. Each one holds an `updates` array, and the `type` of an entry determines the shape of its `previous_value` and `current_value`.

**Booleans.** Entries of type `multimodal_pdfs_enabled`, `gdrive_enabled`, `google_drive_search_enabled`, `gmail_integration_enabled`, `google_calendar_integration_enabled`, `research_mode_enabled` and `computer_use_enabled` have two optional fields, each a boolean or null. Of these seven, only `google_calendar_integration_enabled` is among the settings whose changes are currently recorded. The other six may appear in older events.

**An enumeration.** The name `thinking_mode_enabled` suggests a boolean, but its optional values are `"adaptive"`, `"extended"`, `"off"`, `"unspecified"` or null. This setting is also outside the currently recorded list, so it may be found only in older events.

**Maps.** A `cli_op_permissions_enabled` entry describes the CLI operation permissions setting. Both of its fields are optional and hold a map of strings or null, giving the setting immediately before and immediately after the change. An `mcp_tools_enabled` entry describes the MCP tools setting with optional maps of booleans, or null. If the activity's `organization_id` is null, both MCP values are always null, because the change is recorded without its values being returned.

**No values.** Three entry types consist of nothing but `type`: `conversation_preferences`, `cowork_global_instructions` and `claude_code_pr_steward_instructions`. They show that the user's conversation preferences, Cowork global instructions or PR Steward instructions were updated, and the content is omitted.